Rosalind runs a two-person software shop, and a client has asked for a Windows desktop program, written in C++, that works with Zoom meetings. Before she opens an editor she wants one document that tells her what to install and how to set the project up.

The Zoom plugin, a partner-built Claude plugin in Anthropic's knowledge-work-plugins repository on GitHub, has such a document in its Meeting SDK skill. The file is `partner-built/zoom-plugin/skills/meeting-sdk/windows/references/windows-reference.md`, titled "Meeting SDK - Windows Reference". It describes itself as a "Complete reference for Zoom Meeting SDK on Windows including dependencies, Visual Studio setup, and troubleshooting." Rosalind will find system requirements, install commands for the vcpkg package manager, Visual Studio project settings, an alternative CMake template and a `config.json` format there. The plugin as a whole is meant for planning, building and debugging Zoom integrations.